`browser_toolset_20260801` names the Claude Platform browser use tool, and two conditions point toward choosing it. One is a task that remains inside webpages and involves acting on them, such as typing a query into a site's search box and clicking a result. The other is a page that builds its content with JavaScript. In either case Claude works in a browser that your application runs and automates.